**A conversation between two developers about financial reports and the Claude API**

Priya was planning a tool that sends annual reports in PDF form to `claude-opus-5-6`, and she asked Tom whether she had to base64-encode the same report for each question.

Tom said she could skip that. For a PDF she will use over and over, or whenever she wants to avoid encoding overhead, the Files API lets her upload the file and point to it by ID. He showed her the Python SDK calls:

```python
import anthropic

client = anthropic.Anthropic()

with open("/path/to/document.pdf", "rb") as f:
    file_upload = client.files.upload(file=("document.pdf", f, "application/pdf"))

block = {"type": "document", "source": {"type": "file", "file_id": file_upload.id}}
```

The `block` value, he explained, goes into the `content` list of a user message in `client.messages.create`. He added a caveat about platforms. Amazon Bedrock (bedrock-runtime included) and Google managed Claude Models on Google Cloud take base64 sources only, while Microsoft Foundry needs a Hosted on Anthropic deployment for `file_id` sources.

Priya then wondered whether PDFs carried a special price. Tom answered that standard API pricing applies and no extra PDF fee exists. The text of a page typically comes to 1,500–3,000 tokens depending on density, so number-heavy pages deserve attention when she plans, and each page's image adds tokens of its own.

Her last question concerned growth. Tom listed three features that work together with PDF support. Prompt caching improves performance when a report is analyzed repeatedly. Batch processing through the Message Batches API suits a high volume of documents. Tool use fits her plan to record revenue figures, since Claude can extract specific information from a report and supply it as tool inputs.